**`command.run` for stopping a forked skill's command (Claude Code mods)**

`command.run` is the event a Claude Code mod handles to stop the `/command` of a skill that has `context: fork`. The hook, a JavaScript event handler, returns an object with a `text` field and doesn't call `next`, the function that passes the event onward. This event is needed because a `prompt.submit` hook, which normally stops prompts with `{ drop: 'the reason' }`, doesn't run for that kind of command.

```javascript
// Inside a command.run hook, with no call to next
return { text: 'the reason' }
```